A contributor who adds a skill to a shared repository may end up directing an agent on a self-hosted Claude Managed Agents server. Agents can follow skills found in the `.claude/skills` directory of their session's repositories, which makes commit rights there equal to the power to instruct them. The related switch is `git.repository_skills` (`CMA_GIT__REPOSITORY_SKILLS`). At its default of `true`, the server points the agent to that directory. Turning it to `false` is only a partial block, because listing the repository's files can still lead the agent to a skill that it then follows.